**Q: Since MCP responses carry the server's name and version, I was going to allowlist trusted servers by that name and switch on some workarounds per version. Good plan?**

A: No on both counts. In Model Context Protocol (MCP) version 2026-07-28, that information travels in the result `_meta` key `io.modelcontextprotocol/serverInfo`, which identifies the server software producing the response. The server reports the value about itself, and the protocol does not verify it, so a matching name proves nothing about who sent the response.

Clients SHOULD NOT rely on it for security decisions, which covers your allowlist, and SHOULD NOT use it to change their behavior, which covers the version-specific workarounds. Its intended uses are display, logging and debugging, such as showing the server's name in your interface or recording its version in a log.